**My box has an IPv4 address, but it's in our provider's carrier-grade NAT range. That still counts for Inference hooks, right?**

It doesn't. The host of your AI security server, the HTTPS service that a Claude Enterprise organization sets as its Inference hooks endpoint, needs an IPv4 address that is publicly routable. Carrier-grade NAT ranges are refused at connect time, along with private and loopback ranges.

Switching to IPv6 won't get around this. A URL whose host is an IPv6 address is refused, and so is one whose host is `localhost`. If the host has both address families, Anthropic uses the IPv4 address, so that is the one that must be reachable from the public internet.